**Q: I've been writing my prompt first and tacking the PDF on at the end. Is that the right order inside a Claude batch message, and which fields does the PDF part need?**

Reverse it: the PDF goes first and the prompt follows, in line with the best practice of placing PDFs before text. In a Message Batches API entry, the user message's `content` list starts with a `document` block, whose `source` has three fields: `type` set to `"base64"`, `media_type` set to `"application/pdf"`, and `data` holding the encoded file. The `text` block comes after it. In Python, with the base64 string in `pdf_data`:

```python
{
    "role": "user",
    "content": [
        {
            "type": "document",
            "source": {
                "type": "base64",
                "media_type": "application/pdf",
                "data": pdf_data,
            },
        },
        {"type": "text", "text": "Extract 5 key insights from this document."},
    ],
}
```

This message belongs in the `messages` list under the entry's `params`.